**Where Claude Code puts a separate git worktree**

When Claude Code runs Claude in its own git worktree, with its own directory and branch, that worktree sits under `.claude/worktrees/`. A developer looking for the files that Claude edited in such a run should look there. The Claude Code name for this way of running is worktree isolation, and it is one way to give parallel agents their own copies of the files.